**Guideline-generation skill: reference files**

The guideline-generation skill, which creates brand voice guidelines in Tribe AI's Brand Voice plugin, lists two reference files. `references/guideline-template.md` is the complete output template, with all sections, field definitions and formatting guidance. `references/confidence-scoring.md` contains the confidence scoring methodology, thresholds and examples. A confidence score is the high, medium or low rating that the skill assigns to each part of the generated guidelines.